**`organization_ids` as the fix for a project tag access error**

`organization_ids` (curl: `organization_ids[]`; java: `organizationIds`; php: `organizationIDs`; csharp: `OrganizationIds`; go: `OrganizationIDs`) lets a parent organization's key leave a child organization out of a report: list the others. In Claude Platform's Usage and Cost Analytics API (beta, header `analytics-usage-cost-2026-08-24`), this matters when the request groups by `claude_project_id` or filters by `claude_project_ids`. Those forms work only if every organization that the request reads has access to project tags, and they return a `400` error otherwise.